The indicators for Claude's pull request review come in two kinds. The leading indicators are time to first review, which should fall to minutes, and the share of review comments resolved without a human touching the branch; their data is stored directly on Git. The lagging indicator sets defects and vulnerabilities caught before merge against those that escape to production, using the PR history and the incident tracker.